**How do I undo the Windows profile read grant, and does it leave junk behind?**

With Anthropic Sandbox Runtime on Windows (alpha), call `forgetWindowsProfileRead({ srtWin })`, or `forgetWindowsProfileReadAsync()` to avoid blocking the event loop, or run `srt-win profile forget`; `windows-uninstall` does the same. The removal takes the sandbox group's entry off every recorded path, leaves each access list as it was, and deletes the empty directories the grant created. Run `srt-win profile status` to see what is recorded. While a sandbox session or command is running, nothing is removed and the call fails with `kept_grants_in_use`, naming the process. Sessions still work after a removal, but they no longer read the profile.